A sports-recap generator mostly rereads a stored style guide and writes short summaries. Its developer suspects that the newer model is discounted only on generated text, which would barely help this app.

The Claude API prices show a lower figure in every category for Claude Fable 5.2 (list prices) than for Claude Fable 5.1 (launch prices), in USD per million tokens:

| Category | Claude Fable 5.1 | Claude Fable 5.2 |
| --- | --- | --- |
| Input | $10 | $8 |
| 5-minute cache write | $12.50 | $10 |
| 1-hour cache write | $20 | $16 |
| Cache read | $0.25 | $0.20 |
| Output | $50 | $40 |

The cache rows belong to prompt caching: a write stores a repeated prefix such as the style guide, and a read reuses it. Each rate is 20% lower on Claude Fable 5.2. Token rates are not cost per completed task, so the developer should test the upgrade on real recaps before switching.